**Trust store of the Kubernetes sandbox images**

The trust store, meaning the set of root certificates that programs consult for TLS connections, is missing four roots in the Kubernetes recipe for Claude Managed Agents self-hosted sandboxes. The omission applies to both of the recipe's images. The roots left out are:

- emSign ECC Root CA - G3
- emSign Root CA - C1
- emSign ECC Root CA - C3
- AAA Certificate Services

This is a known gap of the recipe, and it affects TLS connections to services whose chain ends only at one of these four.